**Keeping a DSA key while adding an ECDSA key for Claude Desktop SSH**

Your SSH agent may hold the only copy of a DSA key, so the key should stay in place, agent included, while you resolve Claude Desktop's complaint about it. The fix depends on the output of `ssh-add -l`. With the DSA key listed, you add an ECDSA key alongside it. With the key absent from the list, you use the steps that Desktop gives under **Details** or **View details**. This guidance applies to errors about DSA keys and to the text `SSH key type ssh-dss (DSA)`.